Writing a runbook for a newsletter-editing service, an on-call engineer reaches the part about the per-customer records the service registered with Anthropic. He had assumed they were set up once and never revisited.

Those records are user profiles on the Claude API. Each one represents an end customer, someone who uses Claude through the service, and its ID travels with every request made for that customer. Two events call for managing an existing profile. One is a change in the end customer's details, for example a publisher that updates the information it gave the service. The other is Anthropic restricting or banning that user profile, an action that can apply to one profile instead of the whole organization.

The runbook gets an entry for each event, both pointing to Anthropic's guidance on managing user profiles.